Dashiell is building a thin HTTP wrapper for his game studio's backend tools. He has reached the method that looks up one stored vault credential and must decide which request headers to expose as options, and with what types.

For the Claude API's beta Retrieve a Credential endpoint, `GET /v1/vaults/{vault_id}/credentials/{credential_id}`, three headers are listed, and each is marked optional. `anthropic-version` is a string. `anthropic-beta` is an array of `AnthropicBeta` values. `anthropic-workspace-id` is a string.

He models the first and third as single strings and the second as a list. The reference examples show typical use: all of them send `anthropic-version: 2026-10-21` and `anthropic-beta: managed-agents-2026-04-01`, while only the Claude Platform on AWS example sends `anthropic-workspace-id`, filled from `$ANTHROPIC_AWS_WORKSPACE_ID`.